A privacy counsel at a logistics company hears about new AI rules every week and wants her tooling to track only the ones that matter to her employer. The ai-governance-legal plugin in Anthropic's claude-for-legal GitHub repository sets that scope during setup. Running `/ai-governance-legal:cold-start-interview` starts an interview that learns the team's practice, and Part 2, "Regulatory footprint" (2-3 min), opens with: "Which regulations are actually on your radar? I don't want to assume — tell me what's real for you."

Her answer drives two other skills in the plugin. /reg-gap-analysis diffs new regulations against the scope she states. /policy-monitor only watches regimes she has marked in scope, so a regime she leaves unmarked is one that /policy-monitor will not watch.